`claude remote-control` runs a Claude Code server whose sessions you use from a phone or browser. Pressing Ctrl+C stops it, and those sessions no longer respond remotely. Claude Code leaves them unarchived under two conditions: no other `claude remote-control` was running in that directory, and this server wasn't started with `--no-create-session-in-dir`. Restore them from the same directory with one of these commands:

```
claude remote-control
claude remote-control --continue
claude remote-control --session-id <id>
```

The first serves your sessions again, while the other two each bring back a single session.